Local Falcon is a plugin in the Claude marketplace, built as an MCP server for the Local Falcon AI Visibility and local SEO platform. Once added, it links Claude to the user's own Local Falcon account. Through that link, Claude can track how businesses appear in two kinds of places: the results produced by AI search and the listings on traditional map platforms.